Zero data retention (ZDR) does not extend to Claude Managed Agents (beta), and that includes scheduled deployments, which start agent sessions on a cron schedule. The one exception is self-hosted Managed Agents under Legacy ZDR. Sessions are stateful resources, and their transcripts persist until they are deleted. HIPAA eligibility is likewise absent for every Managed Agents sub-feature. These terms apply to the endpoints `/v1/agents`, `/v1/sessions` and `/v1/environments`.